`http_client` can be set at two levels in the Anthropic Python SDK. Passed to the `Anthropic` constructor, it configures the HTTP client when the SDK client is created. Passed to `client.with_options()`, it customizes the HTTP client on a per-request basis. The value must be an `httpx2` client, and `DefaultHttpxClient` is recommended because it preserves SDK defaults such as timeouts and connection limits.

```python
from anthropic import Anthropic, DefaultHttpxClient

# In the constructor
client = Anthropic(http_client=DefaultHttpxClient(...))

# Per request
client.with_options(http_client=DefaultHttpxClient(...))
```